**How to tell that an nf-core pipeline finished**

Two signs show that an nf-core run on real data completed: the file `results/multiqc/multiqc_report.html` exists, and `.nextflow.log` contains the text "Pipeline completed successfully". They are checked as follows:

```bash
ls results/multiqc/multiqc_report.html
grep "Pipeline completed successfully" .nextflow.log
```

This pair of commands is the completion check in the last workflow step, Step 6 (Verify Outputs), of the nextflow-development skill from the bio-research plugin in Anthropic's knowledge-work-plugins repository.